**Managing a CRM by describing what you want**

Priya runs sales for a small landscaping supply company. Her team keeps its customers and deals in monday, and she would like to tell an assistant what she needs in ordinary sentences and have the work done in that system.

The monday CRM plugin addresses this. It is a plugin listed in the Claude marketplace on claude.com, at https://claude.com/marketplace/plugins/monday-crm, and its listing opens with the line "Run your monday CRM in plain language." A CRM (customer relationship management system) holds a team's customer and deal records.

Priya can install the plugin from that marketplace page and then state her requests in everyday words. The listing says the plugin covers jobs such as building a pipeline, auditing board health and cleaning up messy data in bulk.